**Fixed role names, Claude Platform on AWS, and the missing pre-save check**

Fixed role names and Claude Platform on AWS share a risk in Enterprise Frontier Safeguards (EFS, in beta). In either case, Anthropic doesn't check a **Draining** bucket (one that a workspace used before and none uses now) ahead of the save that selects it. If the Amazon S3 bucket's IAM roles have been removed, the save can go through although Anthropic is unable to write there. Leave the bucket unselected until its roles are back.